**One beta header for both forms of refusal fallbacks**

Refusal fallbacks, the Claude API beta that retries a declined request on another model, can be written as an array of models or as the string `"default"`. Only one `anthropic-beta` value covers both shapes of the `fallbacks` parameter: `server-side-fallback-2026-07-01`. The earlier `server-side-fallback-2026-06-01` serves the array alone. A 400 on such a request can come from a `server-side-fallback-*` value that is neither of these two.